`stop_reason` shows up on an `advisor_result` (plaintext) or `advisor_redacted_result` (encrypted) only when the advisor tool definition sets `max_tokens`; otherwise it is omitted. In this beta Claude Messages API tool, an executor model consults an advisor model, and the field records why that advisor sub-call ended. Its values match those of the top-level Messages API `stop_reason`. This definition turns the field on:

```json
{
  "type": "advisor_20260301",
  "name": "advisor",
  "model": "claude-opus-5-6",
  "max_tokens": 2048
}
```